**Nightly cleanup of long-running chats**

*A scheduled job of ours tidies up conversations that sat idle all day. Which Claude API feature lets that job condense a chat whenever it runs, on our schedule?*

On-demand compaction fits this case. It is a beta feature meant for applications that want to set the moment of summarization themselves. Your job sends a single request holding the conversation plus the `compaction` parameter, set to `{"type": "summarize"}`, with the beta header `compact-2026-09-04`. Claude returns a summary rather than a reply, delivered as one signed `compaction` block. When the user comes back, the conversation carries on from that summary: the block leads `messages` and the new turn follows. One limit affects scheduling: the conversation must still fit the model's context window when you compact, so run the job before a chat outgrows it.